A retailer's support chatbot sends thousands of requests a day to the Claude Messages API. After the organization began receiving records of Anthropic staff access, a developer sized the log storage for one record per request. The expected flood never came, and she suspects the integration is broken.

The mismatch comes from what Access Transparency records. Its `anthropic_access` events, delivered in the Compliance API Activity Feed, represent human access by Anthropic personnel only. Model serving, safety classifiers and abuse-detection pipelines process content as part of normal operation, and none of them generates an `anthropic_access` event. Anthropic's automated safety systems run in a secured pipeline with no interactive human access. Ordinary chatbot traffic therefore doesn't produce these events by itself. One is written when an Anthropic reviewer manually views covered content, which occurs only for safety review or incident response.